Resumable Messages changes what a Claude refusal reports about fallback credit, the Messages API beta that discounts a retry on another model. When a request has `resumption` turned on and is refused, no fallback credit token is issued. Two fields in `stop_details` come back empty, as this excerpt shows:

```json
{
  "type": "refusal",
  "fallback_credit_token": null,
  "fallback_has_prefill_claim": null
}
```

The first field would otherwise hold the token, and the second would say whether the partial answer can be continued. The resumption token supplies the same credit for these requests.